# Decision Guide: What to Add to CLAUDE.md and Where to Put It

CLAUDE.md is the configuration file from which Claude Code draws project context. The choices below follow Anthropic's guide to CLAUDE.md files.

**Should this entry be added at all?**
Add it if it fixes a real problem you have run into. Leave it out if it only answers a theoretical worry about what Claude might need. The guide names three jobs for the file: supplying architectural context, establishing workflows, and linking Claude to your development tools.

**Who should the file apply to?**

| Situation | Location |
|---|---|
| Your team should share it | Repository root |
| You have a monorepo setup | Parent directories |
| It should apply to all your projects | Your home folder |

**Is the entry about a custom tool or script?**
Document it. Claude Code inherits your complete environment, yet it needs guidance on which of your own utilities to use. Give the tool's name, its basic usage pattern and when to invoke it. If the tool prints help through a `--help` flag, say so, so that Claude knows to check it. If the tool is complex, include examples of the invocations your team uses regularly.

**Is the capability provided by an MCP server?**
MCP stands for Model Context Protocol. Claude Code acts as an MCP client and connects to MCP servers that extend what it can do. You configure those servers in one of three places: project settings, global configuration, or a checked-in `.mcp.json` file.

**Are MCP tools failing to appear?**
Use the `--mcp-debug` flag, which helps troubleshoot connection issues.